Right after upgrading the Python SDK, the developer of a community-garden app sees plot reassignments sit untouched, although they used to run at once. The reassignment is a custom tool in Claude Managed Agents with `permission_policy` set to `always_ask`, and the SDK's session tool runner executes it.

The wait is the expected behavior. In the latest Claude SDK release, the session tool runner and the environment worker hold a call whose `evaluated_permission` is `ask` until your own code sends its `user.tool_confirmation`. An older release can run every call, even a denied one. The app therefore needs an event loop that allows or denies each `ask`, including those that the `auto` policy can return.

Rolling back is no fix. Besides the risk of running denied calls, the types for the new custom tool permission fields require the latest release.